**Q: How can I get Claude Cowork's draft of a call themes brief to sound more like our team's docs, and make it quicker to check?**

Two practices help. For structure and voice, drop an example you like into the working folder, the one holding your transcripts, and Cowork matches it. An earlier themes brief that your team was happy with would serve.

For review, add this phrase to your prompt:

```
flag anything you're not confident about
```

Cowork then marks the points it is unsure of, so you know where to look first when you go through the draft.